**Which per-channel options can I manage in Terraform for a Slack channel set up for Claude Tag?**

The Anthropic Terraform provider, which is in public beta, manages such a channel with the `anthropic_beta_claude_tag_slack_channel` resource. Its `settings` block is required, and the six attributes inside it are all optional:

- `enabled`: whether Claude is on
- `environment_id`: the environment Claude's sessions run in
- `guest_policy`: what Claude does while a Slack guest is in the channel
- `instructions`: instructions for Claude
- `model`: the model Claude uses
- `reply_mode`: how Claude takes part in the channel

Leaving an attribute out has consequences. Terraform clears an omitted `enabled`, `instructions`, `model`, `environment_id` or `guest_policy` so that it is inherited, and the old value cannot be restored. An omitted `reply_mode` keeps its current value.